**Before we move all credential management for Claude in Slack over to scripts, are there cases the API simply won't handle?**

Check two restrictions on the Claude Tag API (beta, Claude Enterprise organizations only), one for organizations and one for Bundles, the objects that hold credentials for outside services.

* **Organization:** Organizations with restricted changes can't add or update credentials. Those that store data outside the US are among them.
* **Bundle:** Some Bundles change only in claude.ai. The Bundle that an on-call setup attaches is one example.

Neither example is a complete list, so confirm where your organization and each Bundle stand before you build. Separately, an individual credential whose `read_only` field is `true` can't be updated or deleted through the API, even with `write:claude_tag`.